A Video SDK Key and Secret are the first prerequisite for generating Zoom Video SDK signatures, the JSON Web Tokens that authenticate users joining a session. Both come from the Zoom Marketplace at marketplace.zoom.us, which requires sign-in. The second prerequisite, according to the authorization reference in the partner-built Zoom plugin for Claude, is server-side code that creates the signatures.